**Newest package version is always the right one, surely?**

*I install the latest of everything. New PHP service, Amazon Bedrock, a Claude model from before 4.7. Any reason to break the habit?*

Yes, this combination is one. On Bedrock, the age of the model determines which `anthropic-ai/sdk` version fits. Releases 1.0.0 and later of the PHP package send API version `2026-10-21`, and Bedrock accepts that version only for Claude 4.7 and later.

Because your model is older than Claude 4.7, pin the package to the 0.x line:

```bash
composer require "anthropic-ai/sdk:^0.61"
```

A service that uses Claude 4.7 or a later model on Bedrock doesn't need this pin, as Bedrock accepts the API version that 1.0.0 and later send for those models.